**My agent fires off a big batch of parallel tool calls in one turn on the Claude API. I figured that alone would blow past the 20-block prompt cache lookback. Should I limit the calls?**

Not for that reason. The lookback window is the 20 positions the system checks backward from a `cache_control` breakpoint for an earlier cache entry, and on the Claude API it doesn't count those blocks individually. An unbroken run of `tool_use` blocks takes up one position. An unbroken run of `tool_result` blocks likewise takes up one.

A turn packed with parallel calls therefore doesn't, by itself, move the previous request's entry out of reach. The grouping applies to consecutive blocks of each type, and other blocks added in the turn still use up positions.